**Finding and forwarding the log of a self-hosted Managed Agents server**

To read what a self-hosted Claude Managed Agents server has logged, look in the system that runs it. Log output goes to standard error, which Docker, Kubernetes, or a service manager picks up. An operator who also wants the lines in an OpenTelemetry collector can have the server send them there, bearing in mind that log lines can identify people. The setting that adds this second destination is `OTEL_LOGS_EXPORTER`, with the value `otlp`:

```
OTEL_LOGS_EXPORTER=otlp
```